A human resources coordinator thinks every manager at her company should use her job-description workflow in Claude. On Team and Enterprise plans, she can publish that skill to the organization's library. She opens the skill and clicks "Publish to org."

Because her organization requires review, she chooses how she would like the skill offered: Available to install, Installed by default, or Required. She can add release notes for the reviewer, and then she submits.

Her choice is only a proposal. The reviewer, who is an owner or someone with permission to review requests, sees it preselected and can change it. The reviewer also decides who gets the skill: everyone or specific groups. A skill she proposes as Required could therefore be approved as Available to install for a few groups.